**Who can allow a failed plugin scan**

The ability to manage **Libraries**, granted through a custom role in claude.ai, lets a member of a Claude Enterprise organization allow a plugin version whose content scan failed. Organization owners have the same power. After the version is allowed, the Plugins API can report its `content_scan` with `status` set to `completed`, `assessment` set to `warn`, and the `reason` carried over from the failed scan. As long as the scan is reported that way, the usual `warn` rules govern the version: members can be served it, and a request can make it the served version.